**Q: In the road trip planner quickstart, all the events land in one burst when the turn finishes. I assume the agent itself holds them back until it's done?**

No, the agent is not the cause the quickstart points to. The road trip planner (a Claude Managed Agents example in anthropics/claude-quickstarts) renders a turn from the session's server-sent events (SSE) stream as it happens, including tool calls, results, retries and usage. When events arrive only in end-of-turn bursts, a proxy is buffering the SSE response. The quickstart's advice is to use `next dev` directly on localhost first. Its normal start command serves the app at `http://localhost:3000`:

```bash
npm run dev
```